Henrik, a game developer, uses a local helper that lets Claude Code inspect his asset files. It crashes on a corrupt texture now and then. In his terminal the tools stay gone after a crash, but his automated asset-check script seems to recover by itself.

The helper is a stdio server, one of the transport types of the Model Context Protocol (MCP), and recovery depends on how Claude Code runs. In an interactive session, a stdio server that exits mid-session or fails its first connection is marked as failed. Henrik starts it again by opening `/mcp` and selecting **Reconnect** from the server's menu.

After a mid-session exit in a non-interactive `claude -p` run or an Agent SDK session, Claude Code starts the server again the next time Claude calls one of its tools. That restart covers exits, not a failed first connection.